A computer science student has cloned anthropics/riv2025-long-horizon-coding-agent-demo, the archived AWS re:Invent 2025 demo, and is staring at its `infrastructure` folder, unsure which commands to type first. The folder's README gives a short sequence using AWS CDK, the toolkit that turns the stack code into AWS resources.

Setup comes first: install dependencies, configure credentials, and bootstrap CDK, which is needed only the first time.

```bash
npm install
aws configure
cdk bootstrap
```

Next she previews what will change, then deploys:

```bash
cdk diff
cdk deploy
```

If she wants her own project name or a different environment, she adds configuration values with the `-c` flag, as in the README's example:

```bash
cdk deploy -c projectName=my-agent -c environment=prod
```

The code is unmaintained and provided as-is, so it suits her learning exercise as a reference.